# Comparing the Five Federation Issuer Routes on the Claude Platform

Five operations make up the federation issuer part of the Claude platform's beta organization API: Create, List, Get, Update and Archive. Each path begins with `/v1/organizations/federation_issuers`, and the operations differ in HTTP method and in what follows that prefix.

| Operation | Method | Path |
|---|---|---|
| Create Federation Issuer | POST | `/v1/organizations/federation_issuers` |
| List Federation Issuers | GET | `/v1/organizations/federation_issuers` |
| Get Federation Issuer | GET | `/v1/organizations/federation_issuers/{federation_issuer_id}` |
| Update Federation Issuer | POST | `/v1/organizations/federation_issuers/{federation_issuer_id}` |
| Archive Federation Issuer | POST | `/v1/organizations/federation_issuers/{federation_issuer_id}/archive` |

The five operations use only three distinct paths. Create and List share the bare prefix, where POST creates an issuer and GET lists issuers. Get and Update share the path that ends in the `{federation_issuer_id}` placeholder, where GET retrieves that issuer and POST updates it. Archive alone has a path of its own, formed by adding `/archive` after the issuer ID.

Sorting by method gives a second view. Two operations use GET, namely List and Get. Three use POST, namely Create, Update and Archive, so the path is what tells those three apart: no ID means Create, an ID means Update, and an ID followed by `/archive` means Archive. No other HTTP method appears among the five.

The requirement that does not vary across the table is the credential. All five routes need an OAuth access token scoped to `org:admin` and do not accept Admin API keys.